At quarter end, a controller named Hyun-woo has to answer three questions from his CFO: what the company filed, what remittances went with those filings, and which sales sat behind them. The data is in Anrok, and he would like to ask Claude for it.

Filings are one of the record types that the Anrok plugin in the Claude marketplace can read. The plugin has four filing tools:

```
list_filings
get_filing_summary
list_filing_remittances
list_filing_transaction_ids
```

For the first question, `list_filings` lists the filings and `get_filing_summary` gets a summary. The second question points to `list_filing_remittances`. The third points to `list_filing_transaction_ids`, which, as its name says, deals in transaction IDs; the plugin has a separate tool, `get_transaction`, for a transaction itself. All four filing tools start with "list" or "get".